**First multi-agent build. Where do I start?**

For most use cases, Anthropic's post "Multi-agent coordination patterns: Five approaches and when to use them," published April 10, 2026, recommends orchestrator-subagent, the pattern in which a coordinator dispatches bounded subtasks to other agents. The stated reason is that it "handles the widest range of problems with the least coordination overhead." Anthropic presents it as a starting point. Teams are advised to watch where the design struggles, and then to evolve toward the other patterns (generator-verifier, agent teams, message bus or shared state) as their specific needs become clear.